**Q: When I open `/model` in fullscreen, my conversation goes dim behind it. Can I stop that? My colleague doesn't see it at all.**

You can turn it off. Claude Code 2.1.353 (December 18, 2026) changed dialogs such as `/model` to dim the transcript, meaning the conversation behind the dialog, in fullscreen. To disable the dimming, set:

```
CLAUDE_CODE_DIM_BEHIND_DIALOGS=0
```

Your colleague may not see it for a few reasons. The dimming doesn't apply on third-party providers, and it was added for fullscreen. They could also be on a version older than 2.1.353, which `claude --version` will show, or they may already have set that variable to `0`.